**Stopped components restart on their own**

While you replace the server API key for self-hosted Claude Managed Agents on Kubernetes, a deployment tool may revert your edits or bring stopped components back up. The cause is automated sync in a tool such as Argo CD. Disable that sync before the first step of the replacement. Re-enable it only after the whole deployment runs again and the configuration that the tool syncs from agrees with what you deployed.